Every hour, a sync service at a telecom company downloads all Claude course records and compares them with its database to find what changed. The developer wants to fetch only records changed since the previous run.

The Admin API endpoint for Claude Academy enrollments has time filters for this. The filters `updated_at[gte]` and `updated_at[gt]` set a time to read from, and `updated_at[lte]` and `updated_at[lt]` set a time to read to. All four need `order_by=updated_at`, which isn't the default, and a time with a time zone:

```
GET /v1/organizations/academy/enrollments?order_by=updated_at&updated_at[gte]=2026-10-08T18:04:10Z
```

The `gte` and `gt` filters can also return enrollments that last changed slightly before the given time. The service may therefore receive a record that it already stored, so it should update rows by the enrollment's `id` instead of inserting blindly.